Event-driven rendering is the approach that the Zoom plugin's reference "Forum-Derived Top Questions (Video SDK)" emphasizes for Zoom Video SDK video display. It means listening for events such as `user-added` and `peer-video-state-change`. The reference, part of Anthropic's knowledge-work-plugins repository, also prefers `attachVideo()` / `detachVideo()` where supported (Web). It offers this answer pattern for common asks about remote video not showing and about rendering self-view or peer video.